"Which plan includes priority support?" can be sent as is, with no instructions about attribution, and claude-opus-5 or another supported model will still attach citations to the text blocks that rely on the supplied documents. This holds for documents returned from a tool call and for documents placed at the top level of a user message. The condition in the Claude Messages API is that they arrive as `search_result` blocks with citations enabled; prompts demanding only JSON might get few or none.